**How to review a system's design with the Opsera DevSecOps plugin**

These steps use Opsera DevSecOps, a plugin from the Claude plugin marketplace, to review a project's architecture and then check changes at commit time. They follow the behavior that the plugin's listing describes.

**Step 1. Have an Opsera account ready.** The plugin requires one, and a free trial is available. The plugin connects to Opsera's cloud platform via MCP (Model Context Protocol).

**Step 2. Start the architecture review.** Run the slash command:

```
/architecture-analyze
```

Natural language is also accepted in place of a slash command. A request of this kind reads:

```
analyze the architecture of this project for risks
```

The same approach works for other analyses. The listing's second example is "audit this repo for HIPAA compliance."

**Step 3. Read the results.** The review of the system design is risk-focused. It examines auth routes and failure modes, meaning the ways in which the system can break, and it generates quantified architecture diagrams.

**Step 4. Make changes, stage them and commit.** No command is needed to trigger the next check. The plugin includes a pre-commit security gate that runs automatically before git commits and scans the staged changes, which are the edits marked for inclusion in the next commit.

**Step 5. Handle a blocked commit.** When the staged changes have critical or high-severity issues, the gate blocks the commit. Those two severity levels are the ones the listing names as grounds for blocking.